Typed constants like `Model.CLAUDE_OPUS_5` should be the default in Anthropic Java SDK code whenever the SDK defines one for the value you want. Compared with `Model.of(...)` or a raw string, a constant brings auto-complete and deprecation warnings. The string-based routes exist chiefly for values that the installed SDK doesn't support yet. Many builder methods that take these enum-like types offer a `String` overload that calls `of(...)` internally, although such an overload is not guaranteed on every method.